**What order of steps does the Claude Tag API expect when I retire a Slack channel that Claude is still active in?**

Turn Claude off first, and remove the channel second: set `enabled` to false on the channel, then send the removal. If you skip the first step, the Claude Tag API (beta, Claude Enterprise organizations only) returns status `400` with the code `slack_channel_enabled`.

The error applies when either the channel's own setting or an inherited setting turns Claude on, so a channel that only inherits the setting needs the same step. Organizations under a restricted compliance configuration, such as zero data retention, are the exception and can remove a channel while Claude is on in it.